# Recipe: a progress view for contract-review runs

**Goal.** Show reviewers what a Claude Managed Agents (beta) workflow run is doing. A workflow run is the server executing, in the background, a program the agent wrote to coordinate many agents. The recipe uses the Python SDK and the `multiagent_20261001` type, which Amazon Bedrock does not support.

**Step 1: define the agent and open a session.** Web search and web fetch are off because contract review has no use for the web.

```python
agent = client.beta.agents.create(
    name="Contract Reviewer",
    model="claude-opus-5-6",
    system="You review contracts. When you're asked to review more than a few contracts, start a workflow run that reads them in parallel and combines the findings. Review one or two contracts yourself, without a run.",
    tools=[{
        "type": "agent_toolset_20260401",
        "configs": [
            {"name": "web_search", "enabled": False},
            {"name": "web_fetch", "enabled": False},
        ],
    }],
    multiagent={"type": "multiagent_20261001", "workflows": {"type": "enabled"}},
)

session = client.beta.sessions.create(
    agent=agent.id,
    environment_id=environment.id,
)
```

**Step 2: feed the summary panel.** Read the session's event stream. Run events are delivered there.

**Step 3: feed the detail panel.** Every agent in the run works in a session thread with its own event stream. List the threads to build the rows, read one to show its history, and stream it for live output.

**Step 4: label the model.** This agent lists no predefined agents, so the run consists of inline agents, which the workflow defines. They use the model of the agent the session runs, `claude-opus-5-6`, and one label covers them all.

**Variation.** To put part of a run on another model, create those agents separately and list them in the `predefined_agents` list of `workflows`. The view can then no longer assume one model for every thread.